**After my agent process restarts and resumes a Claude conversation, I get `system_and_tools_changed`. My saved messages are identical. What did I miss?**

You saved the messages but regenerated the rest. The Claude API's preserved-thinking prefix check covers `system` and `tools` as well as the messages before a replayed `thinking` block. The pattern `system_and_tools_changed` (kind `multiple`) says both were re-rendered while the messages stayed untouched.

Two situations commonly cause it: a restart or resume that derives the prompt and tools again, and a connector that lands on the second request. Inspect your startup, resume and reconnect paths. Store the prompt text and tool text with the conversation and replay them across restarts. Do the same across model switches, since a switch doesn't give you a fresh start either.